Anthropic's announcement "Claude in Microsoft Foundry is now generally available" quoted a customer working in the nuclear field. The customer said that Anthropic and Azure together gave it the best capabilities and the best security in the world, calling that "exactly what nuclear needs". It added: "It's how we compressed a safety analysis that would have taken 200 human days into a single day."